"Claude Security plugin scan" is the custom role that the Claude Security GitHub Action's Microsoft Entra application receives on Microsoft Foundry. It is created with `az role definition create` and assigned on the Foundry resource alone. The plugin's CI.md says not to use the cloud providers guide's Foundry User role, which can also read the resource's API keys.

```json
{
  "Name": "Claude Security plugin scan",
  "Actions": [],
  "DataActions": ["Microsoft.CognitiveServices/accounts/AIServices/providers/action"],
  "AssignableScopes": ["/subscriptions/SUBSCRIPTION_ID/resourceGroups/RESOURCE_GROUP"]
}
```